**A cancellation survey sent to people who didn't cancel**

A fundraising app has an agent draft personalized thank-you letters in bulk. When a batch halts early, the app asks the volunteer, "Why did you cancel?" Several reply that they did no such thing.

The app was reacting to this `result` on `workflow_run.status_ended` in Claude Managed Agents (beta):

```json
{"type": "stopped"}
```

For a workflow run, the execution of a program an agent writes to run many agents, `stopped` means the agent stopped the run or the session was archived. The event doesn't say which, and these two shouldn't be treated as the only causes.

The result alone therefore can't show that a person chose to cancel. The app can display a neutral "Batch stopped" and send the survey only when its own records show that the volunteer asked the agent to stop the run.